**Isn't tabular-review basically the same thing as diligence-issue-extraction, just with a spreadsheet on the end?**

No. The `tabular-review` skill in the `corporate-legal` plugin (Anthropic's `anthropics/claude-for-legal` repository) says outright that it is not issue spotting, and it draws the contrast itself. In its words, the `diligence-issue-extraction` skill "finds the 30 problems hiding in 2,000 documents", whereas tabular review "answers the same 15 questions about all 2,000 documents". Tabular review suits a list of questions that must be answered consistently for every document, and it returns a table with a row per document and a column per data point. The skill calls both approaches legitimate, because they answer different questions.